Contextual retrieval is a technique for making a RAG (retrieval-augmented generation) pipeline more accurate, and Claude Academy teaches it in the course "Claude with Amazon Bedrock". A RAG pipeline splits documents into chunks, smaller pieces of text that can be stored and searched. That split has a cost: each chunk loses its connection to the broader context of the document it came from. Contextual retrieval targets this loss by having Claude write added context for every chunk.